An associate dean is preparing a budget memo and needs numbers, not impressions: what changed for teachers and students when a university course brought in an AI assistant?

Pensive's Claude case study gives four figures she can cite, attributed to that case study. On the instructor side, grading time was cut in half, and the feedback cycle became 60x faster, with grading done in minutes instead of days. On the student side, midterm scores rose 7%, a result reported for large intro CS (computer science) courses, and student questions during discussion sections increased 5x. Pensive is a company that uses Claude to build AI teaching assistants for higher education, including an AI Grader and an AI Tutor. In her memo she keeps the 7% figure tied to large intro CS courses, since that is where it was reported.